MCP tunnels on Claude Enterprise are for the members of your organization who work in claude.ai. Through a tunnel, Claude gets a path to a Model Context Protocol (MCP) server inside your private network, such as one for an internal knowledge base. To get access on Claude Enterprise, ask your Anthropic account team.